**House style without pasting it every time**

Staff at a parks department paste the same paragraph into each new conversation, asking Claude to write in plain language and spell out acronyms. New hires forget, and the answers vary between Claude Desktop and Claude Code.

An administrator in Claude for Government can put that guidance in **Organization instructions**, under Claude behavior on the **Config** page. These are instructions Claude follows for everyone in the organization, in every product, and the default is None. Two limits matter. The instructions guide how Claude responds, and they are not an enforced restriction, so they are not a way to block a tool or action. Members also do not see the instructions in their applications, so the administrator has to tell staff separately if they should know what was set.